A developer with 300 survey answers to summarize, and no need for instant results, can hand them all to Claude in a single submission. For each answer, the usual Messages API parameters go into an object called `params`, paired with a unique identifier in `custom_id`, for instance `survey-001`. The 300 pairs form a list, which is passed as the `requests` parameter when creating the batch. The result is a Message Batch on the Message Batches API, and its requests are handled asynchronously.